Division by zero is the hazard when rescaling shortened embeddings to unit length, since a row with a norm of zero cannot be normalized. Python code that trims Voyage AI Matryoshka embeddings (coarse-to-fine vectors, such as those from `voyage-code-4`) from 1024 to 256 dimensions should guard against it ahead of the division. In NumPy the guard is `np.any(row_norms == 0)`, followed by a `ValueError`.

```python
import numpy as np


def truncate_to_256(embd) -> np.ndarray:
    v = np.array(embd)[:, :256]
    row_norms = np.linalg.norm(v, axis=1, keepdims=True)
    if np.any(row_norms == 0):
        raise ValueError("Cannot normalize rows with a norm of zero.")
    return v / row_norms
```